An archivist's developer is wrapping a document-scanning pipeline in a Model Context Protocol (MCP) server. To tell the client how many pages are done, he invented a private message called "status" with a percentage field, and other people's clients ignore it.

The standard message in MCP specification version 2026-07-28 is the progress notification, sent with the method `notifications/progress`. Its `params` hold up to four values. `progressToken` is the original token that the client supplied in its request, which ties the update to that request. `progress` is the current progress value so far. `total` is optional and gives the value that progress is measured against. `message` is also optional and carries text for a human reader. His server can put the scanned page count in `progress`, add `total` when the page count is known, and send these notifications for requests that arrived with a token.